**Whom to ask, and what to have ready, before creating a tunnel**

Being on the Enterprise plan is necessary but not sufficient for an organization that wants to create a tunnel in claude.ai. It also has to send a request to its Anthropic account team, have an Owner available, and operate from a supported region. Token creation adds one more dependency: without API key creation enabled, the Owner can't issue the tunnel's tokens. Together these make up the organization prerequisites for MCP tunnels in Claude Enterprise.